# Code review: tightening types after upgrading the Claude Agent SDK for Python

The pull request moves the project to a version later than 0.2.166. This excerpt drew the first two comments, where `msg` is the init system message and `run_agent` is the project's own function.

```python
info = msg.data
model = info["model"]

try:
    await run_agent()
except Exception as err:
    if "exit code 1" in str(err):
        report(err)
```

**Comment 1: type the init payload.** Version 0.2.166 described this payload with the `SystemInitData` TypedDict. Write `info = cast(SystemInitData, msg.data)` to get typed access to `capabilities`, `model`, `mcp_servers` and more. The release also supplied the nested types `SystemInitMcpServer`, `SystemInitPlugin` and `SystemInitPluginError`, along with the literals `FastModeState` and `FastModeDisabledReason`.

**Comment 2: drop the string match.** Version 0.2.140 replaced the bare "exit code 1" error with `ResultError` for the case where the CLI exits after a terminal error result. It subclasses `ProcessError` and carries `subtype`, `errors`, `result`, `api_error_status`, `terminal_reason`, `session_id` and the raw `data` dict.

```python
from claude_agent_sdk import ResultError

try:
    await run_agent()
except ResultError as err:
    report(err.subtype, err.api_error_status, err.terminal_reason)
```

**Comment 3: hook callbacks still pass untyped dicts around.** Typed output classes for specific hooks, plus input fields that had been missing, arrived in 0.2.166. Adopting them gives each hook implementation precise type information.

**Comment 4: the message dispatcher needs another branch.** The dispatcher matches the `Message` union exhaustively with `assert_never`, and version 0.2.137 widened that union with `ConversationResetMessage`. This dataclass has the fields `new_conversation_id`, `uuid` and `session_id`, and it surfaces the CLI's `conversation_reset` frame when `/clear` or another transcript-discarding flow resets the conversation mid-session.